Several `tool_use` blocks in one assistant turn are a normal outcome of a Claude API request with tools on a supported model such as `claude-opus-5-6`. Each block asks the application to run a tool, and the response carrying them has a `stop_reason` of `tool_use`. This behavior, parallel tool use, happens by default with no additional setting. An application that needs to avoid it can disable parallel tool use.